**We were in the research preview. Our MCP tunnel's page has no Connect tokens section and no banner at all, so I assume we're already set up for the current release?**

No. For a Claude Enterprise MCP tunnel, a page in claude.ai under **Organization settings > Tunnels** with neither a **Connect tokens** section nor a banner identifies a research preview tunnel in an organization that lacks access to MCP tunnels. Access from the research preview doesn't carry over. Ask your Anthropic account team for access to MCP tunnels, and then open the tunnel's page again to see which migration path it indicates. The research preview tunnel keeps working in the meantime.